Before a warehouse-operations agent moves from Claude Sonnet 5 to Claude Sonnet 5.5 (`claude-sonnet-5-5`), its lead engineer needs a list of things to search the codebase for. The September 28, 2026 launch named five ways such code could break:

1. Turning off up-front thinking took `thinking: {"type": "between_tools"}` instead of `"disabled"`, at `high` effort or below.
2. Forced tool use, meaning `tool_choice` types `any` and `tool`, returned a 400 error.
3. Thinking blocks were tied to the model and the conversation.
4. The earlier `computer_20251124` computer use tool was not accepted on the Claude API and Claude Models on Google Cloud (Google managed).
5. The advisor tool rejected Claude Opus 4.8, Claude Opus 4.7, and Claude Sonnet 5 as advisors.

Searching for `disabled`, `tool_choice`, `computer_20251124`, advisor settings, and code that replays thinking blocks covers all five.